"Projects that keep Claude in context" is the tagline of the xTiles plugin, one of the entries in the Claude marketplace on claude.com. Someone who wants to install it goes to the address claude.com/marketplace/plugins/xtiles and follows the link labeled "Add to Claude". The tagline matches the two uses that the marketplace entry describes: making a project out of a conversation, and bringing a project back into a chat.